The spending rule of `/claude-api latency-optimize`, the claude-api skill's workflow for shortening Claude API waits, has three parts. A billed run starts only after the user says yes. A budget that the user names approves every run inside it and no run beyond it. Consent to a sibling guide, meaning a related workflow such as `cost-optimize`, merely starts that guide; its sign-offs and billed runs each keep their own yes.